**Pull request description: make the research agent's history append-only for Claude Opus 5.6**

**Why**

The agent calls the Messages API on Claude Opus 5.5 and edits its history without errors. That isn't evidence of safety, since Claude Opus 5.5 and Claude Sonnet 5.5 might let through a request that Claude Opus 5.6 rejects. The cause is the prefix check, in which the API confirms that the `system` prompt, `tools`, and messages before a returned thinking block are unchanged. Claude Opus 5, 4.8, 4.7, 4.6, 4.5, 4.1, and Claude Sonnet 5 don't run it at all.

**Changes, by preparation step**

1. *Find the edits.* There were three: a rewritten `system` prompt, a mutated `tools` array, and a filter that removed blank blocks.
2. *Replace each with an append-only pattern.* New instructions now go in an appended `role: "system"` message, which requires a supported platform. Tools are added or removed in a system message, a beta feature that needs the platform's beta header. Both patterns keep prompt cache hits.
3. *Return all thinking blocks where they were.* The filter is deleted. Empty blocks stay, and so do progress updates, the `thinking` blocks that hold text between tool calls.
4. *Pin MCP tool lists (beta).* Done for the MCP connector configuration.
5. *Run the prefix check test on Claude Opus 5.6.* Pending.

**Testing**

A first run on Claude Opus 5.5 passed. That run leaves progress updates and MCP tool lists untested, so merging waits for the Claude Opus 5.6 run.

**Note for other services**

Claude Opus 4.7, 4.6, 4.5, 4.1, and Claude Sonnet 5 don't accept appended `role: "system"` messages. Services on those models should adopt that pattern at the moment they switch.